A developer on an embedded-firmware team tweaks git one command at a time in the script that runs after each coding session. Turning off signing that way works, but choosing a different SSH command has no effect.

The script is a lifecycle hook on a Claude Code self-hosted runner (public beta on Team and Enterprise plans). On v2.1.280 or later, the runner passes git settings to hooks as `GIT_CONFIG_KEY_n`/`GIT_CONFIG_VALUE_n` pairs and git environment variables. A `git -c` option inside the hook overrides a pair, whether the runner's or yours:

```bash
git -c commit.gpgsign=false commit -q -m "snapshot"
```

It doesn't change `GIT_ALLOW_PROTOCOL`, `GIT_SSH_COMMAND` or `GIT_ASKPASS`, which git reads ahead of any configuration. Set those three in the runner's environment, where the runner leaves them as you set them. `GIT_SSH_COMMAND` and `GIT_ASKPASS` also reach the session's git, so keep credentials out of both.